Two architects share an internal assistant that reviews floor plans. One of them uploads a drawing and tells the other to find it, but the drawing is missing from the colleague's list. The developer who built the assistant on a self-hosted Claude Managed Agents server suspects a sync bug.

The behavior is expected. The assistant stores drawings through the Files API, a preview feature on self-hosted servers that lets clients upload a file once and use it by ID. Both architects have the `user` role. People with the `user` or `developer` role reach only two sets of files: their own uploads, and the files of sessions that they can read. A session is an agent's running conversation with its sandbox.

Switching the colleague from `user` to `developer` would not change this, because both roles share the limit. Only administrators and the server API key reach every file.